**Q: I thought you had to commit to one agent workflow pattern per system, either sequential, parallel or evaluator-optimizer. True?**

No. Anthropic's article "Common workflow patterns for AI agents—and when to use them" (March 5, 2026) says the patterns aren't mutually exclusive and can be nested as complexity demands. It gives two examples. An evaluator-optimizer workflow, in which a generator refines output based on evaluator feedback, might use parallel evaluation, with multiple evaluators assessing different quality dimensions at the same time. A sequential workflow might include parallel processing at certain stages, where several independent operations run before the work moves to the next step.